**What should production logs capture so I can debug dropped thinking later?**

For Claude API models with preserved thinking, such as Claude Fable 5.1, an edit to earlier conversation content invalidates later thinking blocks. Record these items on every request:

- The conversation id and turn index.
- The number of thinking blocks replayed in the request.
- Every entry in `input_transformations`, the response array that reports affected blocks.
- The `anthropic-thinking-prefix-mismatch` header, if present. It is unpublished and may change or stop without notice.
- The HTTP status and, on a 400, the error text.
- The request id.

The replay script `drop_block_probe.py` records all of these, and production telemetry should match it. Add client-side hashes of `system`, `tools` and `messages` so you can locate a change without the header.